**How to write design guidance that Claude can execute**

These steps follow Anthropic's November 12, 2025 article "Improving frontend design through Skills."

1. **Think like a frontend engineer.** Anthropic's core insight is that the more an aesthetic improvement maps to implementable frontend code, the better Claude can carry it out.

2. **Choose axes that translate to code.** Anthropic found targeted prompting works well for typography, animations, background effects and themes.

3. **Set the right altitude.** Altitude, an idea from Anthropic's context engineering article, is how specific an instruction is. Too low is hardcoded logic such as exact hex codes. Too high is vague guidance that assumes shared context. Detailed technical instructions are not required; targeted language that makes the model think critically about each axis is enough.

4. **State principles.** Anthropic's example typography prompt does this in lines like these:

```
Pairing principle: High contrast = interesting. Display + monospace, serif + geometric sans, variable font across weights.

Use extremes: 100/200 weight vs 800/900, not 400 vs 600. Size jumps of 3x+, not 1.5x.
```

The same prompt ends by asking for one distinctive font, used decisively and loaded from Google Fonts.

5. **Name a known aesthetic.** Anthropic says Claude has a rich understanding of popular themes, so a theme can communicate the look a frontend should have. Its example:

```
<always_use_rpg_theme>
Always design with RPG aesthetic:
- Fantasy-inspired color palettes with rich, dramatic tones
- Ornate borders and decorative frame elements
- Parchment textures, leather-bound styling, and weathered materials
- Epic, adventurous atmosphere with dramatic lighting
- Medieval-inspired serif typography with embellished headers
</always_use_rpg_theme>
```